Halting new cloud scheduled task runs across a whole Claude Enterprise organization takes an owner and a single switch; the beta IP allowlist doesn't do it, since blocked users' tasks continue to start. In claude.ai, the owner opens **Organization settings**, goes to the Capabilities settings page, finds **Remote sessions**, and turns off **Scheduled tasks**. Tasks belonging to Claude in Slack may still run afterward.